A colleague who doesn't use Claude can still receive the finished work in another format. For slides, the choices are PowerPoint, Google Slides, or PDF; for written documents, they are Word, Google Docs, or PDF. Anthropic names these export options while describing a Claude Opus 5.5 demo, and they apply to the decks and docs made in Claude.